How expensive is a single truncated attempt? For an agent on the Claude API, the answer decides the output cap. When one cut-off would be costly, allow the maximum of 128,000 tokens per response; otherwise 64,000 is the value to use for agentic work. In either case, stream the response, and have the surrounding code count a cut-off as a failed attempt, which it can detect through `stop_reason: max_tokens`. Both numbers go in the `max_tokens` parameter.